**`tool_result.status` is unavailable in batches**

`status` is the `tool_result` field that reports whether a tool call is `running`, `completed` or `failed` on the Claude Messages API. In batch processing on Claude Platform, a `tool_result` block can't include this field. The restriction is on the field as a whole, so it covers `completed` and `failed` just as it covers `running`, the value that makes a call async.